**Does a prompt hook see pasted text or just the placeholder?**

*When I paste a long log into Claude Code it shrinks to something like `[Pasted text #1]`. I'm writing a `UserPromptSubmit` hook that parses the prompt, so which version will it receive?*

It receives the full content. Along with the common input fields, a `UserPromptSubmit` hook gets a `prompt` field holding the submitted text, and anything that collapsed to a `[Pasted text #N]` placeholder arrives expanded in place.

Your parser should expect wrapper lines as well. In sessions where Claude Code marks pasted text for Claude, the expanded content sits between a `<pasted_content id="…">` line and a `</pasted_content id="…">` line, so handle those two lines when you parse.